**Reading an RBAC Role with the Anthropic Terraform provider**

The Anthropic Terraform provider manages an Anthropic organization and its Claude Managed Agents resources as code. It is in public beta, so later development may bring breaking changes that require configuration updates. Among its data sources, which look up existing objects so that a configuration can use their details, is `anthropic_beta_rbac_role`. It reads one RBAC Role.

The lookup takes a single required argument, `rbac_role_id`. This is a String that holds the ID of the RBAC Role to read, and nothing else has to be supplied.

Five attributes come back, and all of them are read-only:

| Attribute | Type | Contents |
|---|---|---|
| `id` | String | ID of the RBAC Role |
| `display_name` | String | Name of the RBAC Role |
| `source` | Attributes | Whether the role is built-in or custom |
| `created_at` | String | When the role was created |
| `updated_at` | String | When the role was last updated |

Both time attributes are typed as String, and their contents follow the RFC 3339 datetime format. The value of `created_at` records the role's creation, while `updated_at` records its most recent update. Four of the five attributes are therefore plain strings. Only `source` is a nested structure, with its own read-only attributes beneath it.